When a developer on Claude Enterprise can see a model or effort level in the Claude Code CLI yet has requests with it rejected, check the CLI version. Releases earlier than 2.1.199 keep showing options that an admin has restricted, even though those options do not work. The cause is the organization's model access and effort restrictions, which take effect in chat (web, desktop, mobile), Claude Cowork, Claude Code CLI 2.1.199 or later, and most other Claude products. Two products are not yet covered by them: Claude Security and Claude in Chrome.